**Q: How does the plugin-structure skill's advanced example hand tokens and settings to its MCP servers? And can a setting have a fallback?**

Both happen in the `env` field of each server in `.mcp.json`. The enterprise-devops sample, from the plugin-dev plugin in Anthropic's anthropics/claude-plugins-official repository, writes each value as a reference to an environment variable. The `github-actions` server gets its credential this way:

```json
"env": {
  "GITHUB_TOKEN": "${GITHUB_TOKEN}",
  "GITHUB_ORG": "${GITHUB_ORG}"
}
```

For a fallback, the sample uses the `${VAR:-default}` form, where the text after `:-` is the fallback value. The `kubernetes` server does this for its namespace, falling back to `default`:

```json
"K8S_NAMESPACE": "${K8S_NAMESPACE:-default}"
```